The BAA, Anthropic's Business Associate Agreement for HIPAA-ready use of the Claude API, assumes that certain fields hold no protected health information (PHI). Four groups of fields fall under that expectation: workspace names, user information (name, email, and phone number), billing data, and support tickets. PHI, which is any individually identifiable health information, typically appears elsewhere: in prompts and responses, in attached images and PDFs, and in file names or metadata tied to message content.